**Moved to dynamic filtering and `max_uses_exceeded` vanished from our alerts**

*We switched from `web_search_20250305` to `web_search_20260209` on the Claude Messages API. Is the cap no longer enforced?*

It is still enforced, but the symptom depends on how Claude called the search. For direct calls, going over `max_uses` produces a `web_search_tool_result` that is an error with the code `max_uses_exceeded`. Your new version defaults to dynamic filtering, where Claude searches from code execution and filters the results in code. Exceeding the cap there ends the code execution run with an error, so your alerts need to watch for that as well.

`max_uses` limits searches per turn, and a failed search uses up the allowance just as a successful one does.